`budget: null`, sent when updating a Claude Managed Agents scheduled deployment (beta header `managed-agents-2026-04-01`), clears the deployment's spending cap. The step is not permanent, since a budget can be added back in a later update. More generally, a deployment's `budget` is accepted on create and on update rather than at creation only. These update rules differ from the ones for a session's budget.

```json
{ "budget": null }
```